**Q: I renamed a connected folder a while ago on my Mac and nothing popped up. I assumed Claude Desktop would ask the moment I changed the name.**

The rename itself doesn't trigger anything. On macOS 14 or later, Claude Desktop asks about a renamed or moved folder when Claude next runs a shell command in a cloud session that uses that folder. Until then, no prompt appears.

The trigger is different if your organization hosts sessions on its own servers. There, the prompt shows up when Claude can't list, read, or save files in the folder. In either setup, it asks whether to keep the folder connected at its new location.